`nltk` and `rouge-score` are the two additional Python dependencies of the Promptfoo evaluation suite in the claude-cookbooks summarization guide. Anthropic's evaluation README says they must be installed in order for the suite's custom evaluations to run properly. They are required on top of node.js and npm, which Promptfoo itself needs. One command installs both:

```
pip install nltk rouge-score
```